**Q: I opened the full list of my chats in Claude to delete a bunch, but there are no checkboxes anywhere. Did I go to the wrong screen?**

If you got there by hovering over the left side of the window and selecting "View all", you are in the right place: that is the Recents list of the Claude app. The checkboxes show up on hover. Move your pointer over a conversation, and its selection box appears. Checking that box selects the conversation for bulk deletion.

Repeat the hover and check for every conversation you want to remove. After you have made your selections, click the "Delete Selected" button to delete them together.